Who ended a connector share on a Claude artifact and whose share it was are separate questions, and the Compliance API feed (`GET /v1/compliance/activities`) answers them in separate fields. The revoker is in `actor`, which is the system if the sharer turned out to have only view access; the original sharer is in `shared_by_user_id`. The artifact and the connector (MCP server) appear as `claude_artifact_id` and `mcp_server_id`. After revocation, the connector's calls stop running with that member's access. This activity's type is `claude_artifact_connector_share_revoked`.